A game developer has a crash that testers keep reporting. She has a screenshot and a rough memory of yesterday's update, but no stack trace, and she wonders whether that is enough to ask Claude for help.

It is enough to begin with the `/debug` skill of the Engineering plugin, found in Anthropic's knowledge-work-plugins repository on GitHub. The skill asks the user to describe the problem and says that any of these inputs help:

- An error message or stack trace
- Steps to reproduce
- What changed recently
- Logs or screenshots
- Expected versus actual behavior

Since any of the five helps, she doesn't need to collect all of them first. Her screenshot falls under logs or screenshots, and the update falls under what changed recently. She can type `/debug` with a description of the crash and supply both.